The lead engineer on a solar panel sizing tool refuses to merge a new check until she has watched it go red. The check should catch code that edits a conversation and so invalidates Claude's earlier reasoning.

On the Claude API, a thinking block fails the prefix check when content before it changes. Five steps give a test that can detect this:

1. From the tool's own code, send the beta header `thinking-binding-controls-2026-08-01` and `thinking.block_binding.prefix_mismatch_behavior` set to `"drop_block"` on each request, to a model with preserved thinking such as `claude-sonnet-5-6`.
2. Use prompts that require thought, and confirm that the first response has a `thinking` block, since adaptive thinking can skip easy prompts.
3. Fail only on `input_transformations` entries with reason `prefix_binding_mismatch`.
4. Make a deliberate change, such as a `system` prompt on the third request only.
5. Check that `input_transformations` lists the thinking blocks located after the change.